On Anthropic-operated platforms, Claude Sonnet 4.5, Claude Opus 4.1, Claude Sonnet 4 and Claude Opus 4 are retired, and Claude Opus 4.5 is deprecated; partner-operated platforms retire models on timelines they set themselves. This matters for older desktop automation built on Claude's computer use tool. The four retired models, together with Claude Haiku 4.5, are the ones matched to the beta tool version `computer_20250124` (header `computer-use-2025-01-24`), whereas Claude Opus 4.5 pairs with `computer_20251124`.